**Q: I wanted to name our company's Claude plugin marketplace "agent-skills." Are some names off limits?**

Yes, and `agent-skills` is one of them. Seven names are reserved and can't be used for an organization plugin marketplace on Claude Team or Enterprise plans:

- `claude-code-marketplace`
- `claude-code-plugins`
- `claude-plugins-official`
- `anthropic-marketplace`
- `anthropic-plugins`
- `agent-skills`
- `life-sciences`

The block goes beyond this list: names that impersonate official Anthropic marketplaces are also refused. Choose a name that isn't one of the seven and doesn't pass itself off as an Anthropic marketplace.